Passing the official Claude plugin schema is not enough for an organization that wants a stricter policy floor. For that reason a fixed set of security and policy invariants (step 11) sits on top of the schema check, deliberately tighter than the schema and not following upstream changes. The other two layers do follow upstream: the canonical schema check (step 20), through a fresh CLI install on each run, and the per-plugin quality checks (steps 30, 40 and 41), through that same CLI. These three layers make up the `validate-plugins` action in anthropics/claude-plugins-community.